Some rows from the Claude API's beta Get Connector Usage endpoint (`GET /v1/organizations/analytics/connectors`, Claude Enterprise plan, `read:analytics` key) identify their connector with an opaque id that a person cannot read. The endpoint looks up a readable label for them when the request is served, drawing on the organization's connectors, removed ones included, and returns it as `connector_display_name`. That label can be passed in `filter[]=connector_name:{value}` to find the row. Sorting and pagination still rely on the field that holds the id, `connector_name`, which remains the row's stable key.